An auction house's agent enters lots into desktop software and drafts catalog text through a tool the developer defined. Staff like watching the draft appear while it is being written. On Claude Haiku 4.5 a beta header enabled that; on Claude Haiku 5.5 the requests fail with a 400 error.

The feature is fine-grained tool streaming, and the conflict is between its header and the toolset. A request that sends `fine-grained-tool-streaming-2025-05-14` together with a toolset entry such as `{"type": "computer_toolset_20260801"}` returns a 400 error.

The developer removes the header and enables streaming tool by tool, adding this to the definition of each user-defined tool that needs it:

```json
"eager_input_streaming": true
```

Here that means the catalog-drafting tool. Other user-defined tools in the same Messages API request need the field only if they also require fine-grained streaming.